**Q: Does Claude's Adobe Journey Optimizer plugin just hand me raw JSON from the APIs?**

No. According to its Claude marketplace listing, the Adobe Journey Optimizer plugin turns the retrieve APIs of Adobe Journey Optimizer (AJO) into plain-language answers. The listing says this lets users work "without parsing JSON or jumping across product screens." So the information comes from AJO's retrieve APIs, but what you read in Claude is an answer in ordinary language about your journeys, campaigns, offers or channel configurations. You don't have to pick through a JSON response yourself, and you don't have to move between AJO's screens to assemble the picture. The listing describes the AJO MCP server as being in beta.